A portfolio manager worries that an AI tool might give one answer on Monday and a different answer to the same question on Tuesday. He asks how a vendor serving investors weighed that concern when choosing a model.

For BlueFlame AI, which builds an analysis platform for lean investment teams, consistency and reliability were paramount in selecting Claude. In Anthropic's BlueFlame case study, CTO Ed Chu said, "Our clients expect deterministic outcomes—they can't afford randomness in their analysis." Deterministic here means that the same input leads to the same result. Chu continued, "Through our testing, Claude has proven to be consistently reliable." The manager should read this as BlueFlame's finding from its own testing, as reported by its CTO. The case study does not name the Claude model version tested or describe the tests.